**If I turn on a dozen skills, does Claude read all of them top to bottom every time I start a chat?**

It doesn't. In the Claude apps, skills load in three stages. At the start of a conversation, Claude sees only each skill's name and one-line description. When your request matches a description, it reads that skill's `SKILL.md`, the file that holds the skill's instructions. Scripts and reference files come last: Claude opens them only when the instructions point to them.

This is why the description matters. It's what Claude sees before it uses a skill, and your request is matched against it.